**`review_due`, `check_passing`, and `setting_changed` states**

Any of these `state` values on a Security posture attestation means it is not in effect. In the Compliance API daily check, when the newest stored activity is `attested`, `changed`, or `renewed` and its `created_at` equals `attested_at`, seeing one of them gives the verdict Expected. Take action one time for each new state, and do not hold off until an activity arrives. If `state` goes back to `in_force`, the tracking resets.